**Q: I have a service account and a workspace. What Go call attaches the account to the workspace, and can I list the ones already there?**

In the Anthropic Go SDK, use the beta sub-service `client.Beta.Organization.Workspaces.ServiceAccounts`. `Add` takes the workspace ID and an `anthropic.BetaOrganizationWorkspaceServiceAccountAddParams` value, calls POST /v1/organizations/workspaces/{workspace_id}/service_accounts and returns a `*anthropic.BetaServiceAccountWorkspaceMember`. `List` takes the workspace ID and an `anthropic.BetaOrganizationWorkspaceServiceAccountListParams` value, calls GET on that path and returns `*pagination.PageCursor[anthropic.BetaServiceAccountWorkspaceMember]`.

```go
// addParams:  anthropic.BetaOrganizationWorkspaceServiceAccountAddParams
member, err := client.Beta.Organization.Workspaces.ServiceAccounts.Add(ctx, workspaceID, addParams)

// listParams: anthropic.BetaOrganizationWorkspaceServiceAccountListParams
page, err := client.Beta.Organization.Workspaces.ServiceAccounts.List(ctx, workspaceID, listParams)
```